At a 3D-printing shop, a Python agent on Claude Sonnet 5.6 queued a job with its material setting missing. The developer never wrote a tool loop; the Claude SDK's Tool Runner (beta) executes the calls.

A streamed final message can end with a `tool_use` block whose input is incomplete. Older SDK tool runners can run that call, so updating the SDK comes first. Some paths still run it in current releases: calling `generate_tool_call_response()` (or `generateToolResponse()`), and adding the turn with `pushMessages()` or `setMessagesParams()`. Before using any of them, confirm that `stop_reason` is `tool_use`.

One option needs separate thought. With `run_tools_eagerly` (or `runToolsEagerly`), a complete call can run before the stop arrives. A print job could therefore start in a turn that Claude Sonnet 5.6 ends with `schema_enforcement_failed`, a response whose tool calls must not run.